A developer who wants to influence how much the model thinks uses the effort parameter, since thinking itself is always on and the model chooses the amount. Leaving effort unset on the Claude API gives the default of `high`. This mode, in which the model decides and effort steers, is called adaptive thinking, and the combination of always-on adaptive thinking with a `high` default applies to Claude Mythos 5.1, the model for organizations verified through Anthropic's programs.